Lena runs a tutoring startup where several agents draw on the same set of student notes. One should record progress and another should use the notes to pick exercises. So far she pastes a usage paragraph into each agent's prompt by hand.

Claude Managed Agents (beta API) has a field for this on the memory store resource, the entry that represents a store attached to a session. `instructions` is per-attachment guidance on how the agent should use the store. It is rendered into the memory section of the system prompt and is limited to 4096 characters. Because it belongs to the attachment, each session can carry its own guidance for the same store.

The store's `description` is also rendered into the agent's system prompt, so Lena should write it with the agent as a reader. When a store has no description, the session object shows an empty string.